**Q: I've got a chatbot and a coding agent, both on Claude Sonnet 5.5. Should they run at the same effort level?**

Choose separately for each one. Effort (`output_config.effort`) controls how many tokens the model spends, and on Claude Sonnet 5.5 the general starting point is `high`. Agentic and latency-sensitive workloads are the exceptions, and you have one of each.

* **Coding agent:** For agentic coding and multistep tool use, begin at `medium` when the task is well specified. Move to `high` when tasks get harder or longer.
* **Chatbot:** For chat and other work where latency matters, begin at `medium` or `low`.

Both may land on `medium`, but they adjust in different directions. Leave `xhigh` and `max` alone unless your evals demonstrate a quality gain at those levels.